**Thinking types `adaptive` and `enabled`**

`adaptive` and `enabled` are two thinking types described in the reference for the Claude platform's beta Models API. With `adaptive`, the model decides whether to think and how much. With `enabled`, the request uses extended thinking and the caller sets `budget_tokens`. Each name is also a key in the `BetaThinkingTypes` object, where a `supported` boolean says whether a given model accepts thinking with that type.